Port numbers are mandatory in every callback address at a theater chain's identity provider. The engineer setting up command-line sign-in for the chain's showtime-planning agents, which run on a self-hosted Claude Managed Agents server, can't register the usual `http://127.0.0.1/callback`.

Terminal login handles such providers with a fixed port. The engineer registers a redirect URI that names one, and developers pass the matching host and port to `cma-server-admin login`:

| Registered in the provider | Added to `login` |
| --- | --- |
| `http://127.0.0.1:8123/callback` | `-listen 127.0.0.1:8123` |

Port `8123` is an example, and the flag matches whichever port the registered URI contains.

A developer who wants to see what else the command accepts adds `-h`, which lists the other flags:

```bash
./cma-server-admin login -h
```